**Q: I assumed that updating a Managed Agents session on Claude Platform on AWS works like the regular Claude API, with `Authorization: Bearer $ANTHROPIC_API_KEY`. Is that right?**

That header belongs to the direct call at `api.anthropic.com`. Anthropic's curl example for Update Session (beta) on Claude Platform on AWS authenticates differently: it signs the request with AWS SigV4, using your AWS credentials, and has no Anthropic API key Bearer header. Two curl options do the signing:

```bash
--aws-sigv4 "aws:amz:$AWS_REGION:aws-external-anthropic" \
--user "$AWS_ACCESS_KEY_ID:$AWS_SECRET_ACCESS_KEY"
```

The first option holds the signing string with your region. The second passes the access key ID and the secret access key, joined by a colon. The same request also sends the AWS session token as `x-amz-security-token: $AWS_SESSION_TOKEN`, and it goes to `https://aws-external-anthropic.$AWS_REGION.api.aws/v1/sessions/$SESSION_ID`.